Which Claude model makes it cheapest to resend the same airline fare-rules manual thousands of times? A flight-rebooking startup ranks candidates by base input price alone and gets a misleading answer.

With prompt caching, reused tokens are billed as cache reads, which cost less than base input by a factor that depends on the model:

- 0.025x on Claude Fable 5.2, Claude Mythos 5.2, Claude Fable 5.1 and Claude Mythos 5.1
- 0.05x on Claude Opus 5.6, Claude Opus 5.5, Claude Sonnet 5.6 and Claude Sonnet 5.5
- the standard 0.1x on all other models

Fable 5.2 ($8 base), Opus 5.6 ($4 base) and Sonnet 5 ($2 base) therefore all read at $0.20 per million tokens, while Sonnet 5.6 reads at $0.10. The Mythos models have limited availability. The startup's comparison needs each model's own multiplier.